An analyst at a retail chain notices that his plugin report ends partway through the alphabet, and plugins late in the list never appear. His script reads only the first response from Get Plugin Usage, the Claude API endpoint at `GET /v1/organizations/analytics/plugins`, which needs a key with the `read:analytics` scope.

Each response has two top-level fields. `data` is an array of `AnalyticsPluginActivity` rows holding the plugin usage figures. `next_page` is an opaque cursor: a string to hand back unchanged rather than interpret. When more rows remain, he sends the same request again with the `page` query parameter set to that cursor. When `next_page` comes back null, there are no more results and the loop ends. Collecting `data` from every page gives him the full list.